You do not have to write from scratch a request asking Claude to help begin the habits your team is still missing. A message for that purpose can be generated and then posted to Claude in the channel under review. It comes from the habit checklist in the "Introduction to Claude Tag" course on Claude Academy, which builds it after all of its rows have an answer.